**Questions and Answers: Spring.new and Enterprise Customers**

**What is Spring.new?**
It is a platform on which business teams build custom applications from natural language prompts, with no coding expertise needed. Anthropic's customer story lists it as a small North American company using the Claude Platform.

**Which model and cloud does it use, and why?**
Spring.new uses Claude on Google Cloud's Vertex AI. It made that choice after evaluating multiple AI models, and it had three reasons: reliable code generation and tool execution, enterprise security and compliance, and performance and scalability.

**What did Google Cloud contribute on security?**
Spring.new's customers required enterprise-grade security, which running Claude on Vertex AI supplied. CEO Amitay Gilboa said that Google Cloud helps the company gain trust with enterprise customers, because those customers know "they're doing something new but in a safer environment."

**How can an organization see what is being built?**
The platform has transparency features that display each development step. According to the customer story, these build user confidence, and the visibility is crucial for enterprise adoption: an organization can keep its security standards in place while its business users are empowered to build.

**Did speed play a part in choosing Vertex AI?**
Yes. Infrastructure performance influenced the decision. Samuel Stankiewicz, Spring.new's CTO, pointed to token throughput and said that "Vertex AI improves every day in terms of tokens per second."